The Sendcloud plugin for Claude, which connects a Sendcloud shipping account to Claude, lists one tool under each of the prefixes `auth`, `carriers-dp` and `compat`. Going by their names, they concern an OAuth2 token exchange, finalizing a carrier order, and shipping options. Their exact identifiers in the Claude marketplace listing are:

```
auth_OAuth2TokenExchange
carriers-dp_scp_post_dp_carrier_finalize_order
compat_scp_post_compat_shipping_options
```